One word of output does not mean one word's worth of tokens when the model thinks before it answers. Claude Haiku 5.5 (`claude-haiku-5-5`) does that thinking without being asked, and it is counted against the same `max_tokens` limit as the visible answer. In the Python SDK, the settings Anthropic chose for batch sentiment labeling on Claude Haiku 5.5 are therefore `max_tokens=1024` together with `output_config={"effort": "low"}`.

```python
Request(
    custom_id="classify-0",
    params=MessageCreateParamsNonStreaming(
        model="claude-haiku-5-5",
        # thinking counts toward this limit
        max_tokens=1024,
        output_config={"effort": "low"},
        messages=[{
            "role": "user",
            "content": f"Classify as positive/negative/neutral (one word): {text}"
        }]
    )
)
```